# Interview Questions for a Claude Platform Engineer, with Strong Answers

**"How would you control reasoning depth on Claude Fable 5?"**
A good candidate names the effort parameter. Claude Fable 5 has adaptive thinking always on, which means the model chooses how much to think and effort steers the choice. A candidate who proposes `budget_tokens` is describing extended thinking, the manual mode of earlier models. Extra credit goes to knowing that Claude Fable 5.2, Opus 5.6 and Sonnet 5.6 are always on as well, while Claude Haiku 5.5 is listed simply as adaptive.

**"A Claude API request leaves effort unset, and you switch it from Claude Fable 5 to Claude Sonnet 5.6. What changed besides the model?"**
The effort level dropped from `high` to `medium`. Claude Fable 5 and Fable 5.2 default to `high`, whereas Claude Opus 5.6, Sonnet 5.6 and Haiku 5.5 default to `medium`. When a model has no default effort value at all, it does not support the parameter.

**"A colleague says that a million tokens is 750,000 words. Is that right?"**
It is about right for models that predate Claude Opus 4.7. The tokenizer introduced with Opus 4.7, which is the current one, fits roughly 555k words or 2.5M Unicode characters into 1M tokens.

**"A customer asks for Claude Mythos 5. What do you tell them?"**
The candidate should explain that Claude Mythos 5 is offered separately from Claude Fable 5 for defensive cybersecurity workflows, and that the two share specifications and pricing. The customer's organization must be verified through an Anthropic verification program, for example the Cyber Verification Program, before it can get access.